# Code review: a Claude Code `env` block

A teammate who runs Claude Code on Google Cloud's Agent Platform submitted this user settings file, with `<region>` standing in for real region names:

```json
{
  "env": {
    "TASK_MAX_OUTPUT_LENGTH": "50000",
    "SLASH_COMMAND_TOOL_CHAR_BUDGET": "12000",
    "USE_BUILTIN_RIPGREP": "0",
    "VERTEX_REGION_CLAUDE_HAIKU_4_5": "<region>",
    "VERTEX_REGION_CLAUDE_3_5_HAIKU": "<region>"
  }
}
```

**`TASK_MAX_OUTPUT_LENGTH`: delete it.** Claude Code v2.1.277 removed this variable along with the `TaskOutput` tool, so on that version and later the line does nothing. It used to cap how many characters of a background task's output `TaskOutput` kept. Claude now opens the task's output file with the `Read` tool.

**`SLASH_COMMAND_TOOL_CHAR_BUDGET`: valid, though the name misleads.** It overrides the character budget for skill metadata shown to the Skill tool, and the old name survives for backwards compatibility. Without it, the budget scales at 1% of the context window, with 8,000 characters as the fallback. Confirm that an override is wanted.

**`USE_BUILTIN_RIPGREP`: correct if intended.** The value `0` tells Claude Code to use the `rg` (ripgrep) installed on the system and not the copy that comes with Claude Code.

**The two Haiku lines: leave them as written.** They look inconsistent, but both are real names, and each overrides the region for one model. Claude Haiku 4.5 and Claude Haiku 5.5 put the family first (`VERTEX_REGION_CLAUDE_HAIKU_4_5`, `VERTEX_REGION_CLAUDE_HAIKU_5_5`), as do the Fable variables `VERTEX_REGION_CLAUDE_FABLE_5`, `VERTEX_REGION_CLAUDE_FABLE_5_1`, and `VERTEX_REGION_CLAUDE_FABLE_5_2`. Claude 3.5 Haiku is the exception among Haiku models, with the version first in `VERTEX_REGION_CLAUDE_3_5_HAIKU`.